A Claude for Government admin API key, which gives scripts read-only access, works only with the APIs selected for it under **This key can read**. If it reads just one of the Compliance API and the Analytics API, the other API answers with a 403 error. For example, a key created with only **Compliance activity feed** gets a 403 from the Analytics API.